Python 3.10 is the minimum version needed to run release 1.0 of Anthropic's Python SDK, and later Python versions also qualify. A team planning the upgrade can begin by confirming which Python version each of its environments uses, since anything below 3.10 falls short. Anthropic lists this minimum alongside the switch from httpx to httpx2 among the changes that arrive with Python SDK 1.0.